Dropping a resource from Terraform state is not the first fix when a read or delete fails with `Cannot tell whether the resource exists` on Claude Managed Agents on Amazon Bedrock. The error can come from a wrong region or a missing project, so verify the Anthropic provider block's `aws_region` and `workspace_id` and rerun the same command. Only when the resource no longer exists should you reach for `terraform state rm`.